**Zoom AI Companion and Its Points of API Access**

Anthropic's knowledge-work-plugins repository on GitHub has a `partner-built` folder, and inside it is the Zoom plugin, a Claude plugin for planning, building and debugging Zoom integrations. One of its use-case guides, titled "AI Companion Integration", explains how to integrate with Zoom AI Companion for meeting summaries, transcripts and AI-powered features.

The guide lists five things that AI Companion provides: meeting summaries that are generated automatically, meeting transcripts, real-time transcription, smart recording highlights and conversation archives.

These features do not all come through the same interface. According to the guide, summaries and conversation archives are reached through the Zoom REST API, and transcripts through the Cloud Recording part of that API. Real-time transcripts come from the RTMS SDK, which streams transcripts live during a meeting, and the AI controls inside a meeting are exposed through the Meeting SDK. The AI Companion Panel is the exception, since its API access is limited to archive only.

For each job, the guide names the plugin skill to use. Fetching a summary once a meeting is over calls for **zoom-rest-api**, and fetching transcripts in a deterministic backend pipeline calls for **zoom-rest-api** together with **zoom-webhooks**. Streaming transcripts in real time belongs to **rtms**, while **zoom-meeting-sdk** handles the control of AI features in embedded meetings. When an AI agent needs to search Zoom meeting context and invoke tools over it, the skill is **zoom-mcp**.